**`inferenceCredentialHelperWindows` and `allowedPluginMcpServers` (Claude Desktop)**

`inferenceCredentialHelperWindows` is a string that names the credential helper script for Windows. `allowedPluginMcpServers` is an array of objects listing the allowed plugin MCP (Model Context Protocol) servers, each object carrying a `serverUrl`. Claude Desktop v2.2553.0 (2026-09-17) added both as MDM keys for plist or registry deployment. Their JSON equivalents, used for local-file or bootstrap remote configuration, have different names:

```json
{
  "inference": {
    "credential": {
      "commandWindows": "<string>"
    }
  },
  "mcp": {
    "allowedPluginServers": [
      {
        "serverUrl": "<string>"
      }
    ]
  }
}
```